**Decision guide: can Update a Credential make this change?**

The Claude API's beta Update a Credential endpoint edits a credential stored in a vault, but some properties are fixed. Start from the credential's current type, then check whether the property is replaceable.

| `auth.type` | Can be updated | Immutable |
|---|---|---|
| `"mcp_oauth"` | `access_token`, `expires_at`, `refresh` | `mcp_server_url` |
| `"static_bearer"` | `token` | `mcp_server_url` |
| `"environment_variable"` | `secret_value`, `injection_location`, `networking` | `secret_name` |

**You want to rotate a secret.** The endpoint does this for all three types. An MCP OAuth `access_token` and a static bearer `token` each accept 1 to 8192 characters. An environment variable credential's `secret_value` has a lower ceiling of 4096 characters and a minimum of 1. None of the three may contain control characters.

**You want to move from a static bearer token to OAuth.** An update can't do it. The `type` in `auth` must match the credential's current type, and that type can't be changed in any direction among the three.

**The MCP server has a new URL.** An update can't repoint the credential, because `mcp_server_url` is immutable for both MCP OAuth and static bearer credentials.

**The secret needs a different name.** On an environment variable credential, `secret_name` is immutable. Its value, its injection location and its networking scope are the properties open to change.

**The OAuth refresh configuration has changed.** For an MCP OAuth credential, send the updated configuration in the `refresh` object inside `auth`, with `type` set to `"mcp_oauth"`.